**Worked example: running a data room from Claude with Papermark**

Suppose a founder has added the Papermark plugin to Claude and wants to share documents with investors through a data room, Papermark's workspace for deal documents. Each step is a request in natural language. The tools named are those in the plugin's listing whose names match the step.

1. **Build the structure.** The founder writes, "Create a data room with folders for financials and legal." The matching tools are `create_dataroom` and `create_dataroom_folder`, and `get_dataroom` and `get_dataroom_folder` are the retrieval counterparts.
2. **Fill the room.** The plugin supports uploading documents and new versions of them. For the room's contents it has `attach_dataroom_document`, `detach_dataroom_document` and `list_dataroom_documents`.
3. **Find a file.** The founder can ask Claude to search across files.
4. **Share it.** A request for a secure share link corresponds to `create_link`. Papermark's listing says that such links can have expiration dates, NDAs (non-disclosure agreements) and dynamic watermarks. The tool `get_link` is the one named for looking a link up.
5. **See what was read.** The founder asks, "Which pages are investors reading?" The plugin offers page-level analytics, which show what buyers and investors are reading in shared documents.
6. **Clean up.** For removal, the plugin includes `delete_link` for share links, `delete_dataroom_folder` for a room's folders and `delete_dataroom` for the room itself.